A platform engineer at a podcast hosting company wants her own script, and not only the installer, to work with the signing certificates registered for the link between Claude and the episode catalog. She has a short-lived token and asks what else the request must carry.

The link is an MCP tunnel in Claude Enterprise, and the interface is Anthropic's tunnel certificate API, which is in beta. The tunnel stack's setup component uses this API to add its certificate authority (CA), the certificate that signs the server certificate.

Code that calls the API with a setup token must send this required header:

```
anthropic-beta: mcp-tunnels-2026-06-22
```

The setup token comes from an Owner, works for one tunnel, and lasts 1 or 7 days, so the script has to run inside that window.